A developer building a screenplay-feedback tool sees Claude Fable 5.2 in the current lineup and wants its numbers before budgeting a trial against the Claude Opus 5 setup she already runs.

Claude Fable 5.2 has a base price of $8 per million input tokens and $40 per million output tokens, compared with $5 and $25 for Claude Opus 5. Its context window is 1M tokens, and its maximum output on the synchronous Messages API is 128K tokens, so her size limits would not change. Its reliable knowledge cutoff is Jun 2026.

Thinking on Claude Fable 5.2 is adaptive and always on: the model decides how much to think, steered by the effort parameter, which defaults to `high` on the Claude API. A trial using 1 million input tokens and 100,000 output tokens would cost $8 plus $4, or $12, at base price.